**Buyer's Questions and Answers: Snowflake Through the Claude Marketplace**

*What is being sold?*
Snowflake, which the Claude Marketplace categorizes as an "AI Data Cloud" product powered by Claude. In the words of its listing, it is "a data and AI platform used by developers, analysts, and business teams to build AI applications, automate workflows, and answer questions from data."

*Which Snowflake products use Claude?*
The listing names three: Cortex Agents, Snowflake CoWork and Snowflake CoCo. It presents them as AI tools purpose-built for governed enterprise data, available to every role.

*Where does the work run?*
All of it runs in Snowflake, according to the listing, because that is where data, context and security policies already live.

*Can a team put Claude into software it builds itself?*
Yes. Snowflake's inference API lets customers add Claude to their own applications and workflows. The listing states that in this case the data remains in Snowflake and that the access controls a customer already has apply automatically.

*How is it purchased?*
Snowflake is available through the Claude Marketplace, where the listing carries a "Request to buy" option. It also invites organizations to contact the team to find the right purchasing path.

*Does an existing agreement with Anthropic count?*
An organization that already holds an Anthropic commitment can apply it to a Snowflake purchase on the Claude Marketplace. The option depends on having such a commitment in place.